**Questions before your first `ant beta:sessions connect`**

*What does the command do?* It is part of the `ant` CLI, and it links your terminal to a Claude Managed Agents session that already exists. The transcript so far is loaded, and new activity appears while the agent works. You can do more than watch: the same view lets you message the agent, interrupt it, and allow or deny a tool call that is held for approval.

*Which CLI release do I need?* Version 1.32.0 or later. Update the CLI if yours is older.

*What do I pass to it?* The ID of a session in your workspace:

```bash
ant beta:sessions connect sesn_011CZkZAtmR3yMPDzynEDxu7
```

*Where do I find that ID?* There are three places to copy it from: the response returned when the session was created, the output of `ant beta:sessions list`, and the Claude Console.

*Can a script run it?* The terminal view is the wrong tool for that, because the command needs an interactive terminal unless `--web`, the flag that opens the session in a browser, is given. For scripts, use `ant beta:sessions:events stream` and `ant beta:sessions:events send`.

*Will leaving the terminal view stop the agent?* No. Ctrl+C detaches you, as does Ctrl+D when the input line is empty, and the session carries on running. The next time you connect, its full history loads, including whatever happened while you were away.